`slch_` and `slws_` are the ID prefixes that the Claude Tag API (beta, Claude Enterprise organizations only) uses when updating Claude's settings in Slack: `slch_` for a channel and `slws_` for a workspace. List Slack Workspaces returns the `slws_` IDs. A channel's ID comes from listing channels with Slack's own IDs as filters, shown here in Python:

```python
client = anthropic.Anthropic()

page = client.beta.organization.claude_tag.slack_channels.list(
    slack_workspace_id="T01ABCD2EFG",
    slack_channel_id="C05HJKL6MNP",
)

for channel in page.data:
    print(channel.id)
```